**Q: How do the pieces fit together in a Zoom meeting bot? Where does the AI come in?**

The architecture in the Zoom plugin's meeting-bots guide has three parts: the Zoom meeting, the bot and an AI pipeline. The bot runs on Linux and uses the Zoom Meeting SDK. Data moves in both directions between the meeting and the bot, and the bot receives raw audio and raw video. It then hands that media downstream to the AI pipeline, which performs transcription and analysis. The AI work is therefore a separate stage that the bot feeds.